# What a listing in Claude's Connectors Directory commits an author to

The Connectors Directory lists MCP servers that provide tools and data to Claude. An author who submits one takes on obligations of several kinds.

The first kind is formal. Two documents govern every server in the directory: the Anthropic Software Directory Terms and the Anthropic Software Directory Policy. Compliance with both is required.

The second kind continues after submission. By submitting a connector, the author agrees to maintain its security and functionality, to respond promptly to security issues, and to provide descriptions and documentation that are accurate.

The third kind is the set of requirements that a submitted MCP connector must meet. Among them, the connector has to satisfy Anthropic's security standards, and its documentation has to give clear instructions for setup and use. Local connectors have an extra duty, which is to include privacy policies, and a missing or incomplete policy results in immediate rejection.

One further item is optional and concerns only connectors that open external links. The author of such a connector can supply allowed link URIs, a list of the link targets that the server will request. With the list in place, users aren't prompted to confirm each link to a declared destination. Without it, a confirmation prompt appears every time the connector opens a web link. Each entry on the list must belong to the submitting organization.